Good news reaches a theater-tech shop whose app converts directors' notes into lighting cue sheets: the sign-off is in. A developer has his hand on the deploy switch, since sample calls return sensible cue sheets.

One check remains. On Claude Platform, a whole-application setup for Enterprise Frontier Safeguards (EFS), where a single approved user profile covers every request, gets verified between approval and real traffic. The thing to inspect is the bucket that the shop holds.

He sends a few test requests through the workspace with EFS on, each with the profile's ID in the `anthropic-user-profile-id` header. Then he opens the bucket and looks for objects that weren't there before. Timing matters too: this verification comes after the approval, so his earlier sample calls don't replace it. Real cue-sheet jobs start once new objects have appeared.